# How to Connect a User's Zoom Account

These steps follow "Building a SaaS App with Zoom OAuth Integration", a guide in the partner-built Zoom plugin in Anthropic's knowledge-work-plugins repository.

**1. Register the app.** In Zoom Marketplace, set App Type to OAuth and add the scopes `meeting:write`, `meeting:read` and `user:read`. Point the redirect URL at your callback route; the guide's example is `https://yourapp.com/oauth/callback`.

**2. Create a state value.** The OAuth `state` parameter guards against CSRF (cross-site request forgery) attacks. Generate a random value and keep it in the session so that the callback can verify it:

```javascript
const state = crypto.randomBytes(16).toString('hex');
req.session.oauthState = state; // Verify in callback
```

**3. Send the user to Zoom.** A `/connect-zoom` route saves the state and redirects to Zoom's authorization URL with four query parameters: `response_type=code`, `client_id`, `redirect_uri` and `state`.

```javascript
app.get('/connect-zoom', (req, res) => {
  const state = generateSecureState();
  req.session.oauthState = state;
  
  res.redirect(
    `https://zoom.us/oauth/authorize?` +
    `response_type=code&` +
    `client_id=${CLIENT_ID}&` +
    `redirect_uri=${REDIRECT_URI}&` +
    `state=${state}`
  );
});
```

**4. Exchange the code and save the tokens.** Once the callback arrives and the state has been verified, trade the authorization code for an `access_token` and a `refresh_token`. Encrypt both before writing them to the user's record, and set `token_expiry` to 3600000 milliseconds, or one hour, from now:

```javascript
const { access_token, refresh_token } = await exchangeCode(code);

await db.users.update({
  zoom_access_token: encrypt(access_token),
  zoom_refresh_token: encrypt(refresh_token),
  token_expiry: Date.now() + 3600000
}, { where: { id: userId } });
```